**Q: Our target language lacks several features our code leans on. In the Claude Code Migration Kit, I assume each implementer agent can choose whichever translation suits its file best?**

It can't. Section 2 of the kit's rulebook template, `templates/RULEBOOK.md`, gives every source-language construct that the target lacks exactly one canonical translation, recorded in a table. One placeholder row, for instance, maps null or optional values to `Option<T>`, never sentinel values.

Two duties follow from the table. An implementer, the agent writing the translation, violates a rule by inventing a second mapping for a construct that is already listed. A reviewer who comes across a construct that isn't listed flags it for the table. Rows are added as the survey finds them.